**Batch helper routes for a Zoom Scribe proxy**

Batch helper routes are the endpoints that a Zoom Scribe proxy server exposes for batch jobs. The Scribe samples validation in the Zoom plugin for Claude, drawing on the official zoom/scribe-quickstart sample, says they are naturally expressed as these five routes:

```
POST /batch/jobs
GET /batch/jobs
GET /batch/jobs/:jobId
GET /batch/jobs/:jobId/files
DELETE /batch/jobs/:jobId
```